Why would a streamed Claude API request print nothing while Claude writes a long tool argument? The API is holding that parameter value and validating it before sending it on, so a large value stays invisible until generation of it is complete. That behavior is standard buffered streaming. It applies when two things are absent: the optional `eager_input_streaming` field on the tool, and the `fine-grained-tool-streaming-2025-05-14` beta header on the request.